# Questions and answers: errors from Delete RBAC Group Claude Code Managed Settings

These answers cover `DELETE /v1/organizations/claude_code/managed_settings/rbac_groups/{rbac_group_id}`, the call that deletes an RBAC Group's Claude Code managed settings. It belongs to the Claude Code Managed Settings API, a beta for Claude Enterprise organizations only.

**Where does the error code appear?**
The specific code is the value of `error.details.error_code` in the response body.

**Which codes can the endpoint return?**

| `error.details.error_code` | HTTP status |
|---|---|
| `cmek_key_disabled` | 400 |
| `settings_history_limit_exceeded` | 400 |
| `sandbox_egress_restricted` | 403 |
| `rbac_group_managed_settings_not_found` | 404 |

**Is the status enough to tell the errors apart?**
It is not, since `cmek_key_disabled` and `settings_history_limit_exceeded` share status 400. A client that needs to distinguish them reads the code.

**Do these four codes cover every failure?**
They do not. Like any method, this one can also return the general HTTP errors, so error handling needs a default branch.

**What happens if the group never had managed settings?**
The delete returns `404`, and the code is `rbac_group_managed_settings_not_found`.

**Should a client resend a delete that returned `503`?**
Resending is safe. The first delete may already have applied, and if the second attempt returns `rbac_group_managed_settings_not_found`, the settings no longer exist.